A backend engineer maintains a message broker with dozens of config-file settings and command-line flags. Each setting has been reviewed alone, but she worries that two harmless-looking ones might switch off a protection when set together.

The Claude Security plugin for Claude Code covers this question in its attack-surface-analysis skill. Stage 3 of that skill's pipeline is the Configuration Interaction Audit, which examines the target's runtime configuration options, from both the config file and the CLI, for dangerous combinations. These are combinations of two or more options that implicitly disable or bypass a security-relevant feature, or that are logically inconsistent yet accepted without error.

She should not expect a general bug hunt from this stage. If individual vulnerabilities turn up along the way, they are a byproduct of the audit and not its goal.